**Am I right that I can leave the dates off a TRES Finance rollup rule and it will keep working on new transactions?**

Yes, and the tres-rollup-rules skill in the TRES Finance plugin for Claude Code prefers it that way. A rollup rule consolidates repetitive sub-transactions into one entry per interval, and one created with no start or end date defaults to "from the beginning of time, indefinitely". It therefore keeps catching matching transactions going forward. The skill says the rules Claude creates should normally be open-ended like this. Claude is told to set `startDate` and `endDate` only when you explicitly want the rule bounded, so say so if you need limits.